Adding `user.created` and `user.deleted` to a Zoom webhook subscription is done, in the partner-built Zoom plugin's example from Anthropic's knowledge-work-plugins repository, by passing them along with the events already subscribed:

```javascript
await updateWebhookSubscription(token, [
  'meeting.started',
  'meeting.ended',
  'recording.completed',
  'user.created',  // New event
  'user.deleted'   // New event
]);
```

The array goes out as `{ events }` in an axios `PATCH` to `https://api.zoom.us/v2/webhooks/options`, with the headers `Authorization: Bearer <access token>` and `Content-Type: application/json`. That request is what the example's `updateWebhookSubscription` function wraps.